Users of Noor's research assistant app often begin by uploading big reports and data files. The app then has to shrink the conversation almost at once, and answers about those files suffer. As product manager, she wants evidence that a larger window reduces this.

One customer in Anthropic's 1M context announcement reported a measured change with Claude Opus 4.6. Before its 1M-token context window, the customer said, "we had to compact context as soon as users loaded large PDFs, datasets, or images — losing fidelity on exactly the work that mattered most." Compacting means condensing earlier material to make room. The result after the change: "We've seen a 15% decrease in compaction events." The customer added that its agents now run for hours without forgetting what they read on page one. The 15% figure is that one customer's report.